**Worked example: surveying similar trials with the clinical-trial-protocol-skill**

Suppose a researcher has an idea for a drug to treat pancreatic cancer and wants to see comparable work before writing anything. She runs the clinical-trial-protocol-skill from Anthropic's life-sciences repository in Research Only Mode, which consists of Steps 0 and 1.

In Step 0, Initialize Intervention, she describes the drug and supplies her technical specifications and research data. The skill accepts substantial material of this kind and keeps it under the `initial_context` field of `intervention_metadata.json`, where later steps can reference it. That file, which also records intervention info and status, sits in `waypoints/`, the directory holding all of the skill's analysis data as JSON or markdown files.

Step 1, Research Similar Protocols, looks for similar trials, FDA guidance and published protocols. The clinical trials MCP server that the skill relies on provides `search_clinical_trials`. A search could set `condition` to "pancreatic cancer" and `phase` to "2". Because `status` defaults to "recruiting", finished studies would need "completed" or "all"; "active" is the remaining option. Results default to 25, and `max_results` can go no higher than 100. Searches by intervention, sponsor and location are also possible.

For a closer look at one trial, `get_trial_details` takes its `nct_id` and gives back the eligibility criteria, outcomes, study design and contact information.

Similar trials, FDA guidance and recommendations are stored in `01_clinical_research_summary.json`. The researcher's deliverable is a comprehensive research summary in the form of a formatted .md artifact.